**Three `Stopped watching` reasons caused by your own commands**

Three reasons in Claude Code's `Stopped watching` line trace back to a command that you typed during a watch, which is Claude's ongoing pull request work after `/ship` or `/steward`:

- `you moved to another session`: `/clear`, `/resume`, or `/branch` can cause this.
- `another loop took its place`: you started a `/loop`. Before v2.1.331, the wording is `its check-ins were replaced`.
- `your new command took over this session`: you ran `/ship` or `/steward` again.